**I've always told my team that admins are untouchable through the Claude Admin API and must be removed by hand. A coworker says that's wrong for Claude Console. Who's right?**

Your coworker, with two caveats. In a Claude Console organization, an organization admin can be removed through the Admin API, but only with the right credential. And in a few organizations the request returns a 400 error whichever credential is used, so switching credentials won't help there.

Any script that does this should check that the request succeeded, because a failed removal leaves the access in place. Your version does hold for Claude Enterprise organizations, where the API can't remove admins and the job is done in claude.ai organization settings.